Tunnel credentials for an MCP tunnel in Claude Enterprise number four, assuming the setup component of the tunnel stack creates the certificates. Two are tokens: the connect token, valid for 90, 180, or 365 days, and the setup token, valid for 1 or 7 days. Two concern certificates: the server certificate, which lasts 90 days, and the certificate authority (CA), which lasts 5 years. If you supply your own certificates, no setup token is needed and the upkeep is different.